Still seeing Google's "Access blocked" page an hour after your administrator said the Claude Console was approved? In Claude Models on Google Cloud (Anthropic managed), that can be a matter of timing. Changes an administrator makes in the Google Admin console to allow the Claude Console app have a delay of up to 24 hours before they apply.